While auditing a sports-league scheduling product, a developer finds four spellings of what looks like one model across four deployments, including one with an at sign. She wants to know what each should become when the product moves to the newer Haiku model.

Claude Haiku 4.5 is named differently by platform, while Claude Haiku 5.5 uses the same ID on all four of these:

| Platform | Claude Haiku 4.5 | Claude Haiku 5.5 |
| --- | --- | --- |
| Claude Models on Google Cloud (Anthropic managed) | `claude-haiku-4-5-20251001` | `claude-haiku-5-5` |
| Claude Models on Google Cloud (Google managed) | `claude-haiku-4-5@20251001` | `claude-haiku-5-5` |
| Microsoft Foundry | `claude-haiku-4-5` | `claude-haiku-5-5` |
| Claude Platform on AWS | `claude-haiku-4-5` | `claude-haiku-5-5` |

The at-sign form is the Google-managed offering on Google Cloud. Neither the `@20251001` nor the `-20251001` ending survives the move. Amazon Bedrock is a different platform from Claude Platform on AWS and uses its own prefixed IDs.